**Q: I'm on a university IT team. How would we put Claude inside our own systems?**

You would use the Claude Developer Platform. Anthropic says it lets universities build AI directly into their own research tools, course platforms, or campus systems. Access comes through the Claude API, which gives faculty developers and university IT teams a way to integrate Claude into custom applications and existing workflows. That covers both new software and processes already in place, and Anthropic suggests that if the right tool for your research doesn't exist yet, you can build it.